Sifting through technical documentation and verifying citations are two examples of complex web search queries where, Anthropic said in February 2026, users can expect gains similar to its BrowseComp and DeepsearchQA results. On the Claude API, the behavior comes by default when Claude Opus 4.6 or Sonnet 4.6 is paired with the new web search and web fetch tools. That default behavior, filtering results with code before they enter context, is dynamic filtering.